**Need a checklist to show teammates before they hit Clear attestation. What belongs on it?**

List three costs. On the Security posture page in claude.ai, clearing an attestation has these effects:

- **The comment is deleted.** This includes a comment that you cannot see, and the deletion cannot be undone.
- **The attestation ends.** If it is still in effect, clearing ends it.
- **Attesting again may not be possible.** Afterward, the page does not always offer a way to attest on that control again.

The last item rules out treating a clear as a reliable start-over. A teammate who clears with a plan to re-enter the same value might find no way to do so on the page.